Where a plugin gets cloned during an automated SHA refresh is decided by the marketplace entry's index, and the plugin's name never plays a part in forming that target path. Values interpolated into shell commands are, in every case, quoted and accompanied by `--` markers. Both practices belong to the security design of `bump-plugin-shas`, the GitHub composite action in `anthropics/claude-plugins-community` that keeps external plugin pins current.